# Interview Question: Two "Identical" Claude API Requests That Never Share a Cache

**The question.** A report generator calls the Claude API with `cache_control` markers, the breakpoints that tell prompt caching where a cached prefix ends. Its author insists that consecutive requests are the same, yet they do not hit the cache. The system prompt opens with a line such as `Generated at <current time>`, each request's UUID is written into the instructions, and some embedded JSON comes out with its keys in varying order. What is wrong, and what should change?

**A weak answer** proposes extra markers. Markers cannot repair a prompt whose parts are in the wrong order, however many are added. Most caching comes for free once stable and volatile content are ordered correctly.

**A strong answer** starts from the cache key. The key is derived from the exact bytes of the rendered prompt up to each breakpoint, so requests that mean the same thing can still fail to match. One differing byte at position N invalidates every breakpoint at position N or later. Reordered JSON keys are enough to cause that, and so is a tool list that differs by one tool.

The candidate then applies the rule to each suspect:

- *The time in the header.* Stable content has to physically precede volatile content. With a timestamp interpolated at the top of the system prompt, nothing after it can be cached, whether markers are present or not.
- *The UUID.* Like timestamps and random IDs, it is new on every request. The candidate removes it or moves it to the very end of the prompt, and treats the timestamp the same way.
- *The JSON.* Its key order has to stay the same from one request to the next.